An aquaculture startup's feeding-plan agent overwrote a carefully tuned note about winter rations, and the developer now wants to copy all of the agent's notes to a separate backup table before each edit.

If those notes live in a memory store, Claude Managed Agents already keeps that history. A memory store (public beta) is a collection of small text files, called memories, that persists across sessions. Every mutation to a memory produces a memory version, an immutable snapshot with an ID beginning `memver_`. Each version has an `operation` of `created`, `modified` or `deleted`.

The overwrite therefore appears as a `modified` version, and the earlier snapshot of the winter note is unchanged. These versions give the developer an audit trail of what happened to each memory and allow point-in-time rollback. They also support redaction, which is needed when a past snapshot holds something like a secret.